$200 million in annualized recurring revenue, or ARR, within a year of launch is one of the main figures in Anthropic's Claude Platform case study on Lovable, an app-building platform. The 12 months were counted from the product's launch in November 2024. Anthropic also gave a more recent number: $400 million ARR as of the writing of the case study.